When an Azure Key Vault's network default action is `"Deny"`, two parties need an allowed address during setup of Claude's customer-managed encryption keys (CMEK). You need one for running `az keyvault key` commands, and Anthropic needs its outbound IP addresses listed. A default action of `"Allow"` is also accepted. In both cases `publicNetworkAccess` must be `"Enabled"`, as a private endpoint isn't a supported option. The list that holds Anthropic's addresses is `networkAcls.ipRules`.